**Q: My understanding is that adding raw product shots to a Seedance job in QuickDesign only pins down how the prop looks and leaves the action alone. Correct?**

Correct, according to the QuickDesign skill. It says that product anchors, meaning raw product photos passed as extra `--reference-image` flags and labeled `@Image2` and `@Image3`, don't dominate the action. Seedance 2.0 R2V (reference-to-video) treats them as identity locks for the prop. The action, pose and setting still come from `@Image1`, which in a product ad is the nano-banana-2 edit of the person holding the item. The skill compares this to `audio_urls` for voice continuity: it is the same pattern, applied to visual identity instead of voice.